**`curl` call to a scheduled task's `/fire` endpoint**

This `curl` command POSTs to the `/fire` endpoint of a Claude Code cloud scheduled task (formerly a routine, in research preview) and starts a run through its API trigger. The task ID `trig_01ABCDEFGHJKLMNOPQRSTUVW` and the token `sk-ant-oat01-xxxxx` are placeholders. Replace them with the task's own URL and token, or the request fails with a `401` authentication error.

```bash
curl -X POST https://api.anthropic.com/v1/claude_code/routines/trig_01ABCDEFGHJKLMNOPQRSTUVW/fire \
  -H "Authorization: Bearer sk-ant-oat01-xxxxx" \
  -H "anthropic-beta: experimental-cc-routine-2026-04-01" \
  -H "anthropic-version: 2023-06-01" \
  -H "Content-Type: application/json" \
  -d '{"text": "Sentry alert SEN-4521 fired in prod. Stack trace attached."}'
```